An inventory app lets the server judge its agent's actions. The developer notices that the agent reads spreadsheets without ever asking the app, yet calls to the app's own stock-lookup function still arrive and need handling.

Both observations fit the `auto` permission policy in Claude Managed Agents. When the server determines that a call is safe, the call executes as it would under `always_allow`, the policy that runs tools automatically. For a built-in tool such as `read`, execution goes ahead without reaching the client for a decision.

Custom tools differ because the application is what runs them. A safe custom call does reach the client, as an `agent.custom_tool_use` event marked `allow`. The app reads the event's `evaluated_permission`, runs the stock lookup when the call is allowed, and returns the answer in a `user.custom_tool_result` event.